Real content has to replace every stand-in: the actual text instead of "This section would include...", the actual charts instead of "Charts would be inserted here...", extracted details instead of "See financial model for details...", and full writing instead of "For brevity, we'll summarize...". Dropping sections to save tokens, abbreviating, and pointing to external files in place of including their content are ruled out as well. These prohibitions belong to Task 5, Report Assembly, of the initiating-coverage skill in Anthropic's financial-services repository.